**I assumed a person is counted either under chat/Cowork or under Chat and Cowork unified, never both. Can I sum those active user counts from the Claude Enterprise Analytics API?**

Summing can double count, since one user can appear on both sides. Chat and Cowork unified brings Cowork's features into claude.ai chat, but some activity from its users, voice mode for example, can still be reported under chat or Cowork. That produces overlap within one day. Weekly and monthly counts can also include a user twice when the window holds both kinds of activity, even on separate days, such as before and after they started. On the day a user starts, or the day it is turned off for them, activity can be divided between products, and the way it divides isn't guaranteed.